Desktop users at a publishing house were supposed to have read-only access to mail and files. One morning an editor found that Claude could send messages. The day before, a different administrator had approved permissions tenant-wide for colleagues who use claude.ai.

The two events are linked. The Microsoft 365 connector in claude.ai uses the same connector app, **M365 MCP Server for Claude**, as the remote Microsoft 365 connector for Claude Desktop on 3P. Approving the write scopes (permissions such as `Mail.Send`) for the whole Microsoft Entra tenant, for either product, makes write actions available to every remote connector user in that tenant. Two routes approve every permission the connector requests, write scopes included: **Grant admin consent for {your organization}** on the app's **Permissions** page, and the admin consent link:

```text
https://login.microsoftonline.com/YOUR_TENANT_ID/adminconsent?client_id=07c030f6-5743-41b7-ba00-0a6e85f37c17
```

Revoking the write scopes returns the tenant-wide approval to read-only.